`results` is the array of rows inside each time bucket returned by `GET /v1/organizations/analytics/usage_report`, the legacy Claude API usage report for Claude Enterprise organizations (key scope `read:analytics`). It takes one of three forms. It is empty when the bucket has no data, it holds a single combined row when `group_by[]` is omitted, and it holds one row per group when `group_by[]` is set. Grouped rows are capped at the top 100 groups per bucket, and no remainder row stands in for the rest.

```bash
curl -G https://api.anthropic.com/v1/organizations/analytics/usage_report \
    -H 'anthropic-version: 2026-10-21' \
    -H "Authorization: Bearer $ANTHROPIC_API_KEY" \
    -d 'starting_at=2026-09-01T00:00:00Z' \
    -d 'group_by[]=model'
```